**Q: Since Richpanel AI is listed in the Claude marketplace, Richpanel's support agent must run only on Claude, right?**

No. Richpanel says its customers choose the model their AI runs on, and it names three options: Claude, GPT or Gemini. The Richpanel AI listing in the Claude marketplace offers a connector for running the Richpanel helpdesk and AI support agent from Claude, and the same listing says the model is the customer's choice. Richpanel also publishes how each model performs and what it costs. That data is public on its AI model leaderboard for customer support and its customer support benchmark.